Which departments have gone quiet on Claude this month? A chief of staff asks that question, and her assistant starts taking the latest date across hundreds of employee rows by hand. The Claude API's List User Activity endpoint, open to Claude Enterprise organizations with a `read:analytics` API key, can aggregate members per RBAC group through `group_by[]`:

```bash
curl -g "https://api.anthropic.com/v1/organizations/analytics/users?starting_date=2026-05-01&ending_date=2026-06-01&group_by[]=rbac_group_id" \
    -H 'anthropic-version: 2026-10-21' \
    -H "Authorization: Bearer $ANTHROPIC_API_KEY"
```

On a grouped row, `last_activity_date` is the latest day any member of the group was active, so one busy member is enough to make the group look recent. In single-day mode it is simply the requested `date`, so a date range suits this question. The field is omitted while last-activity reporting is not enabled.